An app for aquarium hobbyists accepts species care sheets as PDFs. The developer is writing a help article on what happens after an upload and realizes she only pictures a black box: file in, answer out.

PDF support on the Claude API works in three steps, and all active Claude models support it.

First, the system extracts the contents. It converts every page into an image, pulls the text from that page, and provides the text alongside the image.

Second, Claude analyzes both forms. The care sheet arrives as a combination of text and images, so a temperature chart or a tank diagram is available along with the paragraphs.

Third, Claude uses the PDF's contents in its response if they are relevant, and it can draw on textual and visual content alike. Her app only has to send the file in a `document` content block.